Where do the site restrictions go for the extra workers? That question comes up for a developer whose job listing aggregator runs on Claude Managed Agents (beta, header `managed-agents-2026-04-01`). The multiagent session has this entry in the `predefined_agents` list of `subagents`:

```json
{"type": "self"}
```

He has been looking for a place to copy the list of approved job boards onto it. No such copy is needed. A `self` entry has no web settings of its own and follows the current web settings of the session's agent, meaning the agent that the session runs.

He sets `allowed_domains` once, on the `web_search` and `web_fetch` entries of that agent's toolset. Because the entry tracks the current settings, a later change also carries over: after he updates the tools on an idle session, every thread applies the new lists from its next turn.